A corporate development associate has a deal room full of documents and wants an example of turning such a pile into one organized body of knowledge, processed a single time.

Anthropic's claude-quickstarts repository has one: Managed Agents: Knowledge Wiki, a deal-room knowledge wiki built with Claude Managed Agents. The project distills a document corpus once into a versioned wiki held in a memory store. The distillation is one dynamic workflow run with three jobs: it extracts, resolves and consolidates.

The associate does not need to supply her own files to see it work. The worked example is a real M&A (mergers and acquisitions) data room, fetched from public SEC EDGAR filings.